**Decision guide: data handling and chart choice in `/build-dashboard`**

The `/build-dashboard` skill, part of the Data Analyst plugin in Anthropic's knowledge-work-plugins repository, makes an interactive HTML dashboard. It begins by having Claude determine five requirements: the purpose (executive overview, operational monitoring, deep-dive analysis or team reporting), the audience, the key metrics, the dimensions to filter or slice by, and the data source (live query, pasted data, CSV file or sample data).

**Where is the data coming from?**

- *A data warehouse is connected.* The skill directs Claude to query the necessary data and embed the results as JSON within the HTML file.
- *Data was pasted or uploaded.* Parsing and cleaning come first, and the cleaned data is then embedded as JSON.
- *Only a description exists.* Claude is told to create a realistic sample dataset that matches the described schema. The dashboard must note that it uses sample data, and the user receives instructions for swapping in real data.

**What does the chart need to show?**

All charts use the Chart.js library, and the skill pairs each common chart type with a purpose.

| To show | Chart type |
|---|---|
| Time series trends | Line chart |
| Category comparisons | Bar chart |
| Composition, when there are fewer than 6 categories | Doughnut chart |
| Composition over time | Stacked bar |
| Volume with a rate overlay | Mixed (bar + line) |

Two rows concern composition. The doughnut carries a condition on the number of categories, and the stacked bar is the listed choice when composition is tracked over time.